# Migration checklist: moving an agent's tools onto a self-hosted sandbox

A team that runs an agent in a Claude Managed Agents (beta) cloud environment may later need its tools to run on infrastructure the team controls. A self-hosted sandbox does that, and several protections change hands in the move. Work through these items before the switch.

**1. Assign an owner for isolation and hardening.** The place where tools run decides who secures the sandbox. Anthropic secured it in the cloud environment. Once the sandbox is self-hosted, both isolation and hardening are your job.

**2. Rebuild the network limits in your firewall.** `limited` networking and the `allowed_hosts` list are controls for cloud environments. Translate the host list into equivalent firewall rules on the sandbox's traffic.

**3. Review MCP servers separately.** The firewall has no effect on the MCP servers an agent declares. Read the agent's list, and also look for servers that your application sets for an individual session.

**4. Check the domain lists on the web tools.** Web search and web fetch keep running on Anthropic's servers, where your firewall does not limit them. The control for these tools is each tool's domain list, `allowed_domains` (Java, PHP: `allowedDomains`; C#, Go: `AllowedDomains`).

**5. Find every environment variable credential.** This type of vault credential, which gives sandbox code a placeholder in place of the secret, is not available with self-hosted sandboxes. A workflow that depends on one needs a new plan before the move.

**6. Expect no change in coverage or retention.** The compliance coverage of Managed Agents is the same with either option, and so is the length of time it keeps session history.